Ravi, a platform administrator, rotates permissions often, and he worries that a change will break a key that his Claude API organization has connected from outside. He wants an incident opened when the key breaks and closed when it works again.

Two event data types in the Claude API's beta webhooks match those moments. `BetaWebhookExternalKeyFailedEventData` (`external_key.failed`) reports an external key that stopped working, and `BetaWebhookExternalKeyRecoveredEventData` (`external_key.recovered`) reports one that works again. A failure looks like this, with placeholder values:

```json
{
  "type": "external_key.failed",
  "external_key_id": "ekey_...",
  "organization_id": "...",
  "id": "..."
}
```

Both types have the same four fields. Ravi pairs a failure with its recovery through `external_key_id`, an `ekey_...` ID, because `id` is deprecated. Neither type has `workspace_id`, so his handler must not require it.